Dashboards and panels have separate lifecycles as far as the TDengine IDMP Plugin for Claude is concerned, and one of its skills is meant to maintain that separation. Templating a stable dashboard, changing layout or order, reading a dashboard's details, and listing the dashboards are all tasks for that skill, which is named `idmp-dashboard`.